Security teams that run several separate tools need a way to integrate and coordinate them, to hand repetitive tasks to automation, and to streamline how they respond to incidents and threats. Platforms that provide these capabilities today are known as Security Orchestration, Automation, and Response platforms, abbreviated SOAR. That description of the category appears in Anthropic's Zero Trust for AI agents guide, in its discussion of defensive operations.